**Q: I masked only my AWS secret key in Claude Code's sandbox settings, figuring the key ID isn't sensitive. Now AWS rejects everything. What did I miss?**

Masking the secret key alone makes requests fail at AWS. For masked AWS credentials to work, the sandbox proxy has to re-sign SigV4 requests, and for that the variables must be grouped as one credential.

The setting for grouping them is `sandbox.credentials.awsPairs`, available in user or managed settings only. It links masked environment variables that together form one AWS credential. So mask the access key ID as well, as a whole-value `mask` entry in `sandbox.credentials.envVars`. If your variables use the conventional names `AWS_ACCESS_KEY_ID`, `AWS_SECRET_ACCESS_KEY`, and `AWS_SESSION_TOKEN`, Claude Code links them automatically once their whole values are masked. Other names need an `awsPairs` entry.